An agent can be set up to grade its own work against a rubric, and Anthropic's name for this capability is outcomes. It appears in a list of additional capabilities together with webhooks, permission policies, and multiagent orchestration. All four belong to Claude Managed Agents, the service in which users define the task, tools, and guardrails while Anthropic handles the agentic loop.